A litigation manager at an equipment leasing company recognizes the name on a new claim letter but can't recall whether the company has dealt with this sender before, or over what.

The portfolio cross-check, Step 2 of the `/demand-received` skill in Anthropic's claude-for-legal litigation-legal plugin, tells Claude to search the matter log `_log.yaml` for three kinds of connection. A direct match is a matter with the same counterparty, where that counterparty's slug matches the sender. A type match is a similar matter type with this counterparty in the past; closed matters count here because they inform pattern. Subject overlap covers matters that might be the same dispute, for example the same contract, the same product or the same project. An earlier closed dispute with this sender would therefore fall within the search, as would a matter about the same lease.